`user.custom_tool_result` returns the result of a custom tool execution to a Claude Managed Agents session (beta, Claude API). Its `custom_tool_use_id`, 1 to 128 characters, is the id of the matching `agent.custom_tool_use` event. A `session.status_idle` event can also list that id under `stop_reason.event_ids`, but it can come much later, or never.

```json
{
  "events": [
    {
      "type": "user.custom_tool_result",
      "custom_tool_use_id": "<id of the agent.custom_tool_use event>",
      "content": [
        { "type": "text", "text": "Order #1234 has shipped." }
      ]
    }
  ]
}
```